**Restriction keys that keep SSH and WSL plugin updates off**

`allowedWorkspaceFolders`, `blockReadsOutsideWorkingDirectories`, `allowedPluginMcpServers`, and `isLocalDevMcpEnabled` set to `false` are examples of restrictions that affect plugin updates on remote hosts in Claude Desktop on third-party (3P). Under restrictions like these, Claude Desktop doesn't turn on the automatic plugin updates that Claude Code otherwise makes on SSH hosts and in WSL, in version 20.3155.0 or later (19.39161.0 or later with the Enterprise Admin Console).